**A background task that ignores you**

Kwame, a graduate student, has Claude Code reworking his simulation scripts in a background session while he writes his thesis. When he checks on it, nothing comes back. Claude Code reports the state with one of two messages:

```
Session isn't responding
Press enter again to restart this session — it isn't responding
```

Both are background session errors, and both say that the session has stopped answering. The longer one also gives the way out: a second press of Enter restarts the session. Kwame sees the prompt about pressing Enter again, decides that he wants the unresponsive session restarted, and presses Enter once more. That further keypress is what triggers the restart in Claude Code.